For a Bedrock connection in Claude Desktop on 3P (third-party), the path to the AWS CLI is set with `inferenceBedrockAwsCliPath`, the AWS config directory with `inferenceBedrockAwsDir`, and the AWS profile name with `inferenceBedrockProfile`. An AWS bearer token goes in `inferenceBedrockBearerToken`, which is listed without the Admin Console badge that most Connection keys have. The service tier is `inferenceBedrockServiceTier`, the base URL is `inferenceBedrockBaseUrl`, and the AWS region is `inferenceBedrockRegion`.